**Changing how many times a PHP call to Claude is retried**

Two retries is what a PHP application gets from the Claude API SDK when nothing is configured. A developer who wants another number may reach for `new Client(maxRetries: ...)`, but `Anthropic\Client` takes no such named argument, and a top-level `timeout:` is missing too. Retry count and timeout are both options, placed either on the whole client or on one call such as `create()`. The place for them in both cases is `requestOptions:`, although the SDK leaves the `'timeout'` option unenforced.

```php
$client = new Anthropic\Client(requestOptions: ['maxRetries' => 1]);
```